**Q: Which agents can a workflow run use, and where does the Terraform data source show that?**

The Anthropic Terraform provider's `anthropic_beta_agent` data source exposes this under `multiagent.multiagent_20261001.workflows.enabled`. The parent `workflows` attribute says whether the Claude Managed Agents agent can start workflow runs, and the `enabled` block describes what a run's plan can draw on through two read-only attributes.

One is `inline_agents`, which says whether a run's plan can define inline agents; those are not saved. The other is `predefined_agents`, an attributes list of saved agents that a run's plan can use, each resolved to a specific version. Entries in that list have an `id` (String) and a `version` (Number). The same two attribute names appear under `subagents.enabled`, where they apply to spawning session threads instead of to a run's plan.